**New to Zoom Cobrowse here. Walk me through what happens on the customer's side, from page load to the end?**

The zoom-cobrowse-sdk skill in the partner-built Zoom plugin lays out the order for the Zoom Cobrowse SDK. A CDN script first loads `ZoomCobrowseSDK`, and your page calls `ZoomCobrowseSDK.init(settings, callback)`. Next it requests a JWT with role_type=1, the customer role, from your own server and passes it to `session.start({ sdkToken })`. A PIN is generated and the `pincode_updated` event fires:

```javascript
session.on("pincode_updated", (payload) => {
  console.log("PIN Code:", payload.pincode);
});
```

The customer gives that 6-digit PIN to the agent. When the agent joins, `agent_joined` fires and real-time synchronization begins. The session finishes with `session.end()` or when the agent leaves.